Kenji, a student building a coding helper for his robotics club, is writing the approval rule for a tool and can't work out what to put inside the braces.

He is using the `anthropic_beta_agent` resource of the Anthropic Terraform provider, which describes a Managed Agents agent. For the `edit`, `glob`, `grep` and `read` tools in `agent_toolset_20260401`, the `permission_policy` attribute controls whether tool calls are auto-approved or require confirmation. It offers three optional nested attributes: `always_allow`, `always_ask` and `auto`. The resource's schema lists no fields inside any of the three, so Kenji has nothing to fill in and writes the option as an empty object:

```terraform
tools = [{
  agent_toolset_20260401 = {
    configs = [
      { edit = { permission_policy = { always_ask = {} } } },
      { glob = { permission_policy = { always_allow = {} } } },
      { grep = { permission_policy = { auto = {} } } },
    ]
  }
}]
```